Workflow runs in Claude Managed Agents can be restricted to saved agents by removing the plan's ability to define its own. The plan is the agent-written program that a run follows, and unless told otherwise it may define unsaved inline agents. Taking that ability away carries one condition: `predefined_agents` has to contain one agent or more. The control for this is the optional `inline_agents` field on `BetaManagedAgentsMultiagentWorkflowsEnabledParams` in the beta Agents API.